A `storage` value that stays `inactive` has one cause that a platform can check for itself in Enterprise Frontier Safeguards (EFS) on Claude Platform. `storage` is a feature that a customer's approval covers. If the platform marked the customer while it had only the zero data retention (ZDR) terms, that mark leaves the feature `inactive`, and the customer's status can stay `pending`. Every other cause goes to the Anthropic account team, or to the Anthropic sales team when the platform has no account team.